Charts marked "notional USD" in Anthropic's Claude Platform guide "Optimizing for cost and intelligence" report computed prices. Each request's token counts are taken and priced at the rates the guide states, which unless noted are the list prices in effect when the benchmark ran. The resulting dollar values are a calculation from usage and should not be read as amounts taken from an invoice.